Surfers ask a coastal conditions app which beach suits their level. Its developer flagged the long beach guide for reuse, yet Claude processes the guide afresh on every call. The system prompt looks like this:

```json
"system": [
  {"type": "text", "text": "Generated at <timestamp>. <beach guide>", "cache_control": {"type": "ephemeral"}}
]
```

The marker is valid, but the timestamp defeats it. Prompt caching on the Claude API matches the exact bytes of the rendered prompt from its start up to each `cache_control` marker. A timestamp interpolated into the header differs between requests, so everything after it is uncacheable, whatever markers are present.

Stable content has to sit physically before volatile content. The developer removes the timestamp from the system text, leaving only the beach guide under the marker, and either drops the time or moves it to the very end of the prompt.